**Q: I'm designing the table that stores Zoom Phone call records, and the API names are shifting under me. Which identifier fields should I settle on?**

The compatibility strategy in the Zoom Phone migration notes of the Zoom plugin, a partner-built Claude plugin in the anthropics/knowledge-work-plugins repository, recommends standardizing storage on three fields:

```
call_id
call_history_uuid
call_element_id
```

Two of these names appear as path parameters in the newer endpoints that the plugin's API migration map points to. `call_history_uuid` is used in `GET /phone/call_history/{call_history_uuid}`, and `call_element_id` is used in `GET /phone/call_element/{call_element_id}`. The older parameters in that map, `callLogId` and `callHistoryId`, are not on the recommended list.